**Quick one: our upstream IPs shift around, so is an allow-everything CIDR acceptable in staging for a Claude Platform MCP tunnel?**

Avoid it. Putting `0.0.0.0/0` in the proxy's `upstream.allowed_ips` switches SSRF (server-side request forgery) protection off entirely, and local testing is the only setting where that entry belongs. Staging is not local testing.

For MCP tunnels on Claude Platform, currently in research preview, the way to admit a legitimate upstream MCP server is the narrowest CIDR that covers its address. Since `allowed_ips` replaces the default RFC1918 ranges (`10.0.0.0/8`, `172.16.0.0/12`, `192.168.0.0/16`), list any of those that your other upstream servers use as well.